Aiko runs Claude for M365 through a custom manifest that points the add-in at her company's own cloud, which is a third-party platform deployment. One engineer's add-in failed on the sign-in page, another's failed mid-task, and she assumes both error reports looked alike.

They differ. In third-party platform deployments, once the add-in has loaded the user's sign-in, each error report sent to Sentry holds only the type of error, where in the code it happened, the add-in's version, the Office app with its platform and version, the sign-in type, and the name of the built-in tool that failed. The mid-task failure produced that short form.

Reports sent before that point, such as those from the sign-in page, hold more. They also include other details about what failed, the hosts the add-in contacted, the add-in pages visited, and the browser's user agent string.